The Task 1 company research guide for the initiating-coverage skill, in the equity-research plugin of Anthropic's anthropics/financial-services repository, lists four kinds of SEC filing to gather for a public company. The latest 10-K supplies the business description, risk factors, MD&A (management's discussion and analysis) and financials. Recent 10-Qs supply quarterly updates. The DEF 14A, the proxy statement, gives executive compensation and board composition, and 8-Ks report material events, acquisitions and management changes.